**Worked example: one request to `/deposition-prep`**

Suppose counsel using the litigation-legal plugin from Anthropic's anthropics/claude-for-legal repository types "build a depo outline" for a witness and adds that the result should go to a company-wide list. That phrasing is one of the requests the deposition-prep skill is meant for, and the skill can also be invoked directly as `/deposition-prep [witness name]`. Its instructions to Claude play out as follows.

*Context and documents.* Claude loads the case theory and key facts from `~/.claude/plugins/config/claude-for-legal/litigation-legal/CLAUDE.md`, then pulls from the eDiscovery platform the documents written by or mentioning the witness.

*Destination.* Because counsel named where the output is going, Claude must check it before producing anything. The skill lists company-wide lists among the destinations that waive privilege protection, along with public channels, the counterparty or opposing counsel, vendors, and clients in the case of work product. Claude therefore flags the list and offers a privileged version for legal only, a sanitized version for the wider audience, or both. Silently attaching a privileged header and helping paste the outline to the list is ruled out, since the header would not protect it there.

*The outline.* It covers background, key documents, topics tied to the theory and impeachment material.

*A cite problem.* One impeachment point reads that the witness said X, Y and Z, but the transcript page cited supports Z alone. The skill requires a pinpoint cite, a reference to a specific place in the record, to support the entire proposition. Claude either narrows the point or splits it: "said X (Tr. p. 10), Y (Tr. p. 12), Z (Tr. p. 15)". Left partial, the cite would let opposing counsel have the witness read more surrounding transcript, and the confrontation would collapse.